Manual account research can take hours, and a business development team may want to replace that effort with something repeatable that is ready for outreach. Anthropic says a team can build such a workflow with the same connectors and skills in Claude Cowork. How to make that change is among the things taught in the Anthropic webinar titled "Claude for Business Development Representatives".